The row 10 placeholder of the Compliance API's daily Security posture check covers an attestation that the endpoint shows but your stored Activity Feed activities lack. Build it from the response entry and mark it as having no activity. The decision table, which gives each control a verdict, reads it as an `attested` activity at the entry's `attested_at`, with the value that pairs with its `status`, if any does. Update its `status` and `state` on every run that shows the attestation. Once an activity arrives with a `created_at` equal to that `attested_at`, the activity replaces the placeholder.